**Q: After fifteen years in practice we have a procedure for nearly everything. As I understand it, Meridian Connector for Xero has an agent follow those procedures while my staff review the output. Have I got that right?**

Yes, that matches how its listing in the Claude plugin marketplace describes it. A firm turns its procedures into reusable checklists, keeps client context with the work, and has its agent carry out the steps in the client's books. The listing names three things that the accounting team can then focus on: reviewing the work, resolving exceptions and advising clients. The work is delegated to Meridian Starter from Claude or Cowork, across the firm's authorized Xero clients.